**Q: Hi, fairly new to this. I set up a `/loop` in Claude Code that runs one of my skills overnight, and in the morning it was just sitting there waiting for my approval. What did I miss?**

Check whether the skill declares `allowed-tools` or hooks. Claude Code 2.1.325 (November 13, 2026) changed both scheduled tasks and `/loop` so that they ask before running a skill with either kind of declaration. With nobody watching, that question waits for you.

To let the skill run unattended, add a `Skill(name)` rule to `permissions.allow`, replacing `name` with the skill's name. The same rule works whether the skill is started by `/loop` or by a scheduled task.